`loginHistoryExport` is the GraphQL query that triggers the TRES Finance `LOGIN_HISTORY` report, and its shape differs from the other exports. According to the tres-report-create skill in the TRES Finance plugin for Claude Code, it takes only three arguments, with no currency, limit or timestamps, and returns `{ success reportId }`:

```graphql
query($exportFormat: String!, $exportName: String!, $outputFormat: ReportOutputFormat) {
  loginHistoryExport(exportFormat: $exportFormat, exportName: $exportName, outputFormat: $outputFormat) {
    success
    reportId
  }
}
```